A Client ID Metadata Document is a JSON description of an OAuth client, hosted at the HTTPS URL that the client uses as its `client_id`. Under SEP-991, the Model Context Protocol (MCP) proposal created 2025-07-07, it lets a server trust a client it has never seen before. The server bases that trust on three things: the HTTPS domain hosting the metadata, the metadata content itself, and domain reputation and security policies.